**Code review: a Claude Code keybindings file with four broken entries**

A teammate proposed this `~/.claude/keybindings.json` for Claude Code:

```json
{
  "bindings": [
    {
      "context": "Chat",
      "bindings": {
        "ctl+e": "chat:externalEditor",
        "ctrl+ k": "chat:newline",
        "ctrl+s": "chat:newlin",
        "ctrl+m": "chat:newline"
      }
    }
  ]
}
```

**`ctl+e`:** The modifier is misspelled. Claude Code ignores the entire binding when it meets a modifier like `ctl`. Write `ctrl+e`.

**`ctrl+ k`:** Spaces separate the keystrokes of a chord, which is a sequence of keys pressed one after another. This string is therefore parsed as `ctrl+` and then `k`. No keypress matches `ctrl+` alone, so the binding can never fire. Delete the space.

**`chat:newlin`:** This action name is a typo of `chat:newline`. An unknown action makes Claude Code skip the entry, and whatever default binding the key has stays in effect.

**`ctrl+m`:** This shortcut is reserved. Claude Code always receives Ctrl+M as Enter, just as it receives Ctrl+I as Tab and Ctrl+[ as Escape (in terminals using the Kitty keyboard protocol, the Ctrl+[ behavior requires v2.1.242 or later). The other reserved keys are Ctrl+C for interrupt/cancel, Ctrl+D for exit, Ctrl+H, and Caps Lock, which terminal applications are never sent. Drop this line or choose another key.

**Checking the revision:** Claude Code validates the file and records a warning in the debug log for each of these four problems. It also warns about invalid JSON, invalid context names and duplicate bindings within one context. Start Claude Code with `--debug` to read the details before asking for another review.